**We use HTTP hooks in Claude Code behind a corporate proxy, with the Bash sandbox enabled. Anything to configure after upgrading?**

Yes: add the host of every HTTP hook to `sandbox.network.allowedDomains`. Claude Code 2.1.339 (December 7, 2026) changed how HTTP hooks are sent when the Bash sandbox is on, and it did so in two setups. One is yours, a company proxy combined with the sandbox. The other is a self-hosted runner that uses the `--proxy-authorization-*` options with the sandbox on. The instruction is identical for both: go through your HTTP hooks, note which host each one calls, and make sure each of those hosts appears in the `sandbox.network.allowedDomains` list.